**Do models treat the advisor reminder as a gentle hint for later, or do they jump on it?**

Mostly they act at once. Anthropic tested a nudge at turn 2 with the Claude API's advisor tool (beta), where the nudge is a user message reminding the executor model to consult the advisor model. Among nudged attempts, 98 percent on Claude Haiku 4.5 called the advisor immediately, as did 74 percent on Sonnet. An immediate call is not always a well-timed one: it can arrive before the executor has read the problem or gathered context and displace a better call. If your executor already calls reliably from turn N, schedule the reminder after that turn.